**My tagging script skips every archived classic claude.ai project, since archived means the work is over. Safe assumption?**

Not always. A classic project can be archived because someone upgraded it. The upgrade archives the classic project and creates a separate upgraded project in the new projects experience, with an ID of its own, and new work runs there.

So when you pick an ID for the project tag endpoints (beta, header `ce-project-tags-2026-10-09`), check whether the archived project has an upgraded successor. If it does, tag new work with the upgraded project's ID. A tag set with the classic ID after the upgrade stays on the classic project. No field connects the IDs, so copy the new one from the upgraded project's claude.ai URL, after `/project/` and before any question mark.